**Once the Rivet bootstrap is running, how would I call the Zoom API, say to get my list of channels?**

Use the typed wrappers on the client's `endpoints` property. The getting-started pattern in the Zoom plugin from Anthropic's knowledge-work-plugins repository gives this as its common extension, and its example happens to list the user's channels:

```javascript
const channels = await teamchatClient.endpoints.chatChannels.listUsersChannels({
  path: { userId: "me" },
});
```

`teamchatClient` is the Zoom Rivet `TeamChatClient` instance, and the user ID `"me"` is passed inside a `path` object. The same pattern's Marketplace wiring requires the app to include all scopes that its `endpoints.*` calls need, which covers this one.